Where you are typing decides how you install a Claude Code plugin. If a session is already open, enter `/plugin install <plugin>@<marketplace>` at the Claude Code prompt. If you are at a shell prompt and would rather not launch a session, the equivalent is `claude plugin install <plugin>@<marketplace>`. Both forms name the plugin first and, after the `@`, the marketplace, meaning the catalog it is installed from.